**How to enable a single MCP tool and log its calls in Go**

Suppose an MCP server offers many tools and an application should expose only `search_tickets`. With the MCP connector, a beta feature of the Claude API, the Anthropic Go SDK handles this on the toolset, the `Tools` entry that refers to the server. The request is sent with `client.Beta.Messages.New` and lists `anthropic.AnthropicBetaMCPClient2025_11_20` in `Betas`.

**Step 1: turn tools off by default, then enable one.** This arrangement is allowlist mode. `DefaultConfig` carries `Enabled: anthropic.Bool(false)`, and `Configs`, a map keyed by tool name, enables the exceptions.

```go
Tools: []anthropic.BetaToolUnionParam{
    {OfMCPToolset: &anthropic.BetaMCPToolsetParam{
        MCPServerName: "my-server",
        DefaultConfig: anthropic.BetaMCPToolDefaultConfigParam{Enabled: anthropic.Bool(false)},
        Configs:       map[string]anthropic.BetaMCPToolConfigParam{"search_tickets": {Enabled: anthropic.Bool(true)}},
    }},
},
```

**Step 2: keep the server declaration.** A toolset does not work as the whole configuration. The same request also needs an `MCPServers` entry whose `Name` is the value given in `MCPServerName`, here `"my-server"`.

**Step 3: print what happened.** Connector activity appears among the response's content blocks, and a type switch on `block.AsAny()` separates calls from results.

```go
for _, block := range response.Content {
    switch b := block.AsAny().(type) {
    case anthropic.BetaMCPToolUseBlock:
        fmt.Println("call:", b.ServerName, b.Name, b.Input)
    case anthropic.BetaMCPToolResultBlock:
        fmt.Println("result:", b.IsError, b.JSON.Content.Raw())
    }
}
```

An `anthropic.BetaMCPToolUseBlock` tells which server and tool were called and with what input, so `b.Name` is the value to compare against the allowlist. An `anthropic.BetaMCPToolResultBlock` exposes `IsError`, and `b.JSON.Content.Raw()` returns the raw result.